**`model`, `output_config.effort`, `speed` and async tools: retry checklist**

Four settings need attention when you write your own retry of a refused Claude API request and send it to a fallback model, the model that answers instead.

- `model` takes the fallback model's ID as it is named on your platform.
- `output_config.effort` takes one of the effort levels that the fallback model offers.
- `speed: "fast"` gets deleted, unless you have fast mode on the fallback model.
- Async tools can stay only if the fallback model supports them.